A correction given to Claude in a channel carries forward. If a teammate asks for a task to be handled another way, Claude remembers the request the next time. Over a longer working relationship, these adjustments make Claude a closer fit for that channel. This memory for feedback is one of the ways a team steers Claude Tag.